**Quick check: Product Tracking Skills is seven slash commands plus one agent that runs in the background, right?**

Yes. Installing the Product Tracking Skills plugin from the Claude plugin marketplace adds seven slash-command skills and a background tracking watchdog agent. The skills are /product-tracking-business-case, /product-tracking-model-product, /product-tracking-audit-current-tracking, /product-tracking-design-tracking-plan, /product-tracking-generate-implementation-guide, /product-tracking-implement-tracking and /product-tracking-instrument-new-feature. The watchdog is separate from those seven. It works in the background, monitoring commits and automatically flagging gaps in telemetry coverage.